**Preparing a Gusto payroll that shows no employees yet**

When a Gusto payroll comes back with `calculated_at` null and nothing in `employee_compensations`, its roster has not been materialized. Anthropic's small-business plugin says to fill the roster first by sending an empty `employee_compensations` array, and only then to send the actual changes. Where a change goes depends on the worker: only people with a nonexempt FLSA status can have hourly lines edited, while a salaried person is adjusted through `fixed_compensations` using an existing name. Both the populating call and the real one use the tool `update_payroll`.